**Worked Example: Missing Events in an Android Chat Integration**

Suppose a developer has added Zoom Contact Center chat to an Android app. The chat UI opens, but the app never hears about engagements switching or ending. Before deep debugging, she turns to the Contact Center Android preflight runbook from the Zoom plugin in Anthropic's knowledge-work-plugins repository.

She starts with the runbook's three quick probes. The engagement context/status APIs return valid values, so the first probe passes. The start/end flow completes once end-to-end for chat, so the second passes too. The third probe asks whether listener callbacks fire on switch/end events without stale state, and this one fails.

The runbook's fast decision tree says that missing events point to a listener registered too late or one that detached unexpectedly. She therefore compares her code with the runbook's lifecycle order: initialize the SDK context early, get the channel service and register listeners/delegates before actions, authenticate or log in where required, then start or fetch the channel UI and handle engagement status transitions. Her app registers its listener after starting the UI, so she moves registration up to the second stage.

Because the third probe also concerns stale state, she reviews how the app stores state and finds one shared record for all chats. The runbook advises tracking state by `engagementId` instead of assuming a single engagement forever. It also says to keep service and channel state isolated per active engagement, and to handle context-switch events without losing draft or chat workflow state. She reorganizes the stored state by `engagementId` and runs the three probes again.